An account director at an agency has inherited several clients' Spotify advertising. She does not yet know which accounts exist or who belongs to them, one client's billing details need a correction, and a new client has no account at all.

The account-admin component of the Spotify Ads API plugin, listed in the Claude marketplace, covers this work. It administers Spotify Ads API businesses and ad accounts. It discovers businesses and accounts, which gives her the overview she lacks. It lists members, so she can see who is on them. It also creates businesses or ad accounts, which serves the new client.

For the billing correction, one condition applies: account-admin inspects or updates supported profile and billing fields. The correction depends on the field being a supported one.